Resold API access and model gateways let end customers send their own prompts and receive Claude's responses, passed through. Agent or app builders let end customers write instructions for agents of their own and return whatever those agents produce. Claude Platform classifies offerings built on Claude as promptable or non-promptable, and typical versions of these products are promptable. What they share is that the end customer, rather than only the developer, supplies the prompts or instructions.